Tidio's Product Recommendation Engine uses Claude to analyze vague requests, search thousands of products and make personalized recommendations. CTO Marcin Gwizdała gave the example of a visitor to a site selling thousands of RC toys who asks, "I'm looking for something for my eight-year-old niece." He said Claude can understand the request, search products, verify age-appropriateness and recommend matches in six to nine seconds; no Claude version is named. According to Anthropic's customer story, one Tidio customer, Belasante, generated over $60,000 in additional revenue with this capability.